**`ANTHROPIC_BEDROCK_REGION` in the `ant` CLI**

`ANTHROPIC_BEDROCK_REGION` is the environment variable that sets the AWS region when the `ant` command-line tool calls Claude on Amazon Bedrock (`bedrock-runtime`). For a regional endpoint (CRIS), give it a region that the model ID's prefix covers. Here `us-west-2` accompanies the `us.` prefix, and `ant messages create` receives the model, token limit and message as flags.

```bash
ANTHROPIC_BEDROCK_REGION=us-west-2 ant messages create \
  --model us.anthropic.claude-opus-5-6 \
  --max-tokens 1024 \
  --message '{role: user, content: "Hello, world"}'
```